**Q: I installed the Zoom plugin for Claude from Anthropic's knowledge-work-plugins repo. Does it have a list of Zoom's video management endpoints anywhere, or do I have to dig through Zoom's site?**

It has one. The Zoom plugin is a partner-built Claude plugin in Anthropic's knowledge-work-plugins GitHub repository, and its rest-api skill includes a reference file named `references/video-management.md`. That file is an endpoint inventory for the Zoom Video Management API: it lists each operation's HTTP method, path, summary and operation ID, grouped by tag. The file describes itself as the authoritative endpoint inventory for Video Management and says it mirrors the official Zoom API Hub OpenAPI document for that product area. In the repository, the full path is `partner-built/zoom-plugin/skills/rest-api/references/video-management.md`.